**`createMcpExpressApp` (MCP TypeScript SDK)**

`createMcpExpressApp`, exported by `@modelcontextprotocol/express` in the Model Context Protocol (MCP) TypeScript SDK, creates the Express app for an MCP server. For a server bound to localhost, it validates the `Host` and `Origin` headers. The authorization example for protocol version 2026-07-28 calls it without arguments and then listens on port 3000 at `127.0.0.1`:

```typescript
const app = createMcpExpressApp();

app.listen(3000, "127.0.0.1", (error) => {
  if (error) throw error;
  console.log(`MCP server listening on ${MCP_SERVER_URL}`);
});
```